**System prompt instructions: what they replace and what they can't promise**

The system prompt is the `system` field of a Claude Messages API request. It covers two jobs that a prefill, a developer-written final `assistant` message, used to do. Describing a format there handles outputs other than schema-following JSON, and asking for a direct answer removes a preamble. Unlike a prefill, an instruction doesn't guarantee how the response begins. Application code should therefore inspect the returned text.

```python
system="Answer directly, with no preamble. Use a numbered list."
```